Holding a service account key file, you might search for an Anthropic-specific environment variable that accepts it. None exists: the SDK client for Claude Models on Google Cloud (Anthropic managed) defines no environment variable for the credential. It relies on Google's Application Default Credentials instead, so put the path of the key file in `GOOGLE_APPLICATION_CREDENTIALS`:

```bash
export GOOGLE_APPLICATION_CREDENTIALS="$HOME/keys/my-service-account.json"
```